**Q: We've been integrating OAuth providers for years. Any harm in replacing our Sign in with Claude app with a fresh one later, or running two in production?**

Yes, it can split your users' accounts. With signing in with Claude (beta), the user identifier, `sub`, is specific to each OAuth app. The same person gets one `sub` value through your first app and a different value through a second, so two apps can result in two accounts for one user.

Keep sign-in on a single production app for the whole life of the integration. If the motive for a second app is that your product and your connector need different redirect URIs, register the additional URI on the existing app's **Settings** tab in the Claude Console.